**We're on Enterprise. Since Claude in Chrome is generally available now, I assume each employee decides whether our organization has it?**

That decision sits with your admins. Anthropic states that Enterprise admins control whether Claude in Chrome is turned on for their organization. General availability meant that Claude in Chrome left beta and became available on every paid plan, and the admin control applies alongside that. If you work in an Enterprise organization and want to know whether Claude in Chrome is on for you, your admin is the person to ask.